A developer who needs Zoom cloud recordings and automated meeting transcripts for archival, compliance or further processing can fetch them with webhooks and the Zoom REST API. That work is the subject of one use case in the Zoom plugin, a Claude plugin for planning, building and debugging Zoom integrations, published as partner-built in Anthropic's `knowledge-work-plugins` repository on GitHub. The use case is called Recording & Transcription.